**Proving that packaged instructions help**

Dana leads a customer support team and wrote a set of reply guidelines for Claude. She tried three prompts, saw the guidelines load, and now her manager asks whether the replies actually got better.

Her guidelines are a custom skill, a folder with a `SKILL.md` file that Claude loads when a task matches its description. Trying a few prompts shows only that the skill loads. It doesn't show whether Claude's answers are better with it.

The tool for that question is `skill-creator`, a skill from Anthropic that helps write and test other skills. It runs Dana's skill on test prompts that she agrees on, shows her the results, and helps her revise the skill. It is published at github.com/anthropics/skills/tree/main/skills/skill-creator, and it does more in Cowork and Claude Code than in chat.